`ANTHROPIC_API_KEY` is the only external API key that anthropics/agent-sdk-workshop requires. The repo contains hands-on workshop materials for the Python Claude Agent SDK, and each of its tools is backed by static JSON, so no third-party keys are involved. During setup an attendee creates the environment file and pastes the key into it:

```bash
cp .env.example .env
```

Running `./workshop check` catches a missing key, or a key pasted into `.env.example` instead of `.env`, before the timed exercises begin.